**React 19 works with the Zoom Video SDK UI Toolkit, correct? And is the stylesheet optional?**

Neither assumption matches the guidance in the ui-toolkit/web skill of the partner-built Zoom plugin (anthropics/knowledge-work-plugins). Its must-remember rules say to always use React 18, and they explicitly exclude React 17 and React 19. Its installation notes add that React support depends on the UI Toolkit version, that React 18 is commonly required, and that you should check the peer dependencies of the package version you installed.

A separate rule says to always import the toolkit's CSS file. The skill's minimal example does so with this line:

```javascript
import "@zoom/videosdk-ui-toolkit/dist/videosdk-zoom-ui-toolkit.css";
```